**Q: For a monthly report I need just the dreams created within a date window. Does the Claude API filter by time, or do I do it client-side?**

The server can do it. The beta List Dreams endpoint (`GET /v1/dreams`) takes two optional query parameters: `created_at[gt]` keeps only dreams created after a time, and `created_at[lt]` keeps only those created before a time. Both expect RFC 3339 date-time strings. Each bound is exclusive, so a dream created exactly at the timestamp you give is left out.

```bash
curl -G https://api.anthropic.com/v1/dreams \
    --data-urlencode "created_at[gt]=2026-11-01T00:00:00Z" \
    --data-urlencode "created_at[lt]=2026-12-01T00:00:00Z" \
    -H 'anthropic-version: 2026-10-21' \
    -H 'anthropic-beta: dreaming-2026-04-21' \
    -H "Authorization: Bearer $ANTHROPIC_API_KEY"
```